Being an admin is only half of what the Admin API asks for when you connect your own Google Cloud Storage bucket to Enterprise Frontier Safeguards, a beta feature of Claude Platform. The account needs the admin role, and the credential must be an access token whose scope is `org:admin`. Expect to replace that token during a long setup session, because it doesn't stay valid for long: when a call comes back with status 401, obtain a fresh one.